In a tabletop game master bot, the code appends one sentence to the system prompt whenever the party enters a new location. The developer put it at the end, assuming the rules above it would remain cached. Usage on those turns shows no cache reads at all.

On the Claude Messages API, editing the system prompt mid-conversation broke the whole prompt cache in Anthropic's October 2026 test. It covered Claude Fable 5.1, Claude Opus 5.5, Claude Sonnet 5.5, and Claude Haiku 5.5, with the 5-minute cache, automatic caching, and a breakpoint on the system prompt. Adding 25 tokens at the front or at the end gave the same result: nothing read, all 101,000 tokens written. The same text sent as a mid-conversation system message read everything and wrote only itself, so location updates belong there.